To mirror Anthropic's research results in-house, a developer at a toy-trend forecasting studio sets out to copy the test environment used for DeepResearch Bench II, a research-agent benchmark. In those runs the Claude agent had search and fetch tools hosted by the evaluation harness, and no shell. The tools worked over an Anthropic web index containing nothing dated after March 17, 2026. Each task's source article was filtered out, as were the benchmark's own paper and dataset. About a quarter of fetches returned an error.

Her live-web setup will differ on those points, and so will her bill. Anthropic's reported costs cover model tokens at list prices only, because the harness's tools add no charges. The agent made 12 to 33 searches per task, refused attempts counted, so she budgets her own search fees as a separate line.